Reviewing a colleague's workflow change, Sofia asks what happens when Claude, running unattended in CI, tries an action that needs permission and that nobody put on its approved list. She also sees that the change deleted a list of forbidden tools.

The `CLAUDE.md` of the GitHub repository anthropics/claude-agent-sdk-typescript addresses both points. Steps that run the Claude Code action pass `--permission-mode auto` in `claude_args`. In that mode, according to the file, a tool call that needs permission and that the allowed tools do not cover runs only if Claude Code's safety review passes it. The file also says to allow only the tools the job needs and to keep any `--disallowedTools` list a step has. Sofia asks her colleague to restore the deleted `--disallowedTools` list and to trim the allowed tools to what the job uses.